# Activation after install: how Claude Code reloads plugins

Installing a plugin from the `/plugin` panel in Claude Code ends with a summary. `Plugin is now active.` is one possible last line. The other is `Run /reload-plugins to apply.`, sometimes accompanied by the notice `Plugins changed. Run /reload-plugins to activate.` Although the wording reads like an instruction, Claude Code carries it out itself: the panel closes and `/reload-plugins` runs automatically. If a response is streaming at that moment, the reload waits in a queue until the response finishes.

That reload has two kinds of result. `Reloaded:` followed by counts of plugins, skills, agents, hooks, and servers means the plugin is now active.

The second result appears when the reload would add or remove a plugin MCP server, or the `LSP` tool. Such a change invalidates your prompt cache, so Claude Code prints a warning:

```text
This reload changes MCP tools (...) — your next message will re-read the whole conversation instead of using the cache. Run /reload-plugins --force to apply.
```

In the LSP case the line begins `This reload adds the LSP tool` or `This reload removes the LSP tool`. You then choose between running `/reload-plugins --force`, which activates the plugin anyway, and starting a new session.

Two older behaviors matter on earlier versions. Before v2.1.268, an install that didn't activate during the install stayed pending until you ran `/reload-plugins` yourself. Before v2.1.246, the skills figure in the reload summary counted only a plugin's `commands/` entries, so a reload could load a plugin's `SKILL.md` skills and still report `0 skills`.